The `unmapped` object of an Open Cybersecurity Schema Framework (OCSF) 1.6.0 event holds every field of an Anthropic Compliance API Security posture activity that has no OCSF attribute. Each field keeps its Activity Feed name, and fields that your handler does not recognize go there too. A separate rule covers missing data: when an activity field is absent or `null`, the corresponding OCSF attribute is left out.